**Q: I'm new to medical coding. If a visit note has a BMI in the vitals, does the procedure-coding skill in Anthropic's healthcare repo add a Category II code for it?**

No, a value in the vitals isn't enough. CPT Category II codes are tracking codes made of four digits plus the letter F, written ####F. The procedure-coding skill in the anthropics/healthcare GitHub repository treats them under the same rule it applies to quality-reporting G-codes. They are reported when the encounter is part of a quality-reporting workflow, and a data point that simply turns up in routine vitals or history does not trigger one. A BMI recorded during an ordinary office visit therefore produces no ####F code when nothing in the note ties that visit to quality reporting.